A tightly scoped `match` block for a Google Cloud service account pins three values in an Anthropic federation rule, the Workload Identity Federation (WIF) resource that decides which Google identity tokens can be exchanged for Claude API access tokens.

```json
"match": {
  "audience": "https://api.anthropic.com",
  "claims": {
    "sub": "104892101234567890123",
    "email": "inference-worker@my-project.iam.gserviceaccount.com"
  }
}
```

Here `audience` equals what the workload requests from the metadata server, `sub` is the full numeric unique ID, and `email` is the service account address. The block leaves out `subject_prefix` on purpose, since Google's `sub` has no stable prefix.